Someone who wants to see how team members set up hooks for Claude Code can look in the `claude-code/hooks/` directory of anthropics/claude-code-playground on GitHub, which is meant for hook examples arranged one folder per hook. A reader should treat those examples as individuals' own configurations, published in the state they are in. The repository says of its Claude Code setups, hooks included: "These are personal setups shared as-is, not recommendations."